Grace maintains five MCP (Model Context Protocol) servers for her team and has five nearly identical scripts that produce request headers for Claude Code, one per server. She would like to keep a single script that knows which server it is being run for.

Claude Code 2.1.85 added two environment variables to MCP `headersHelper` scripts: `CLAUDE_CODE_MCP_SERVER_NAME` and `CLAUDE_CODE_MCP_SERVER_URL`. They allow one helper to serve multiple servers, so Grace can merge her five scripts into one that reads those variables and branches on them.

The same release changed how MCP OAuth locates the authorization server. As of Claude Code 2.1.85, MCP OAuth follows RFC 9728 Protected Resource Metadata discovery to find it, which is relevant to any of Grace's servers that authenticate through OAuth.